Mei leads a store-opening project for a bakery chain. The owner skims updates on a phone between site visits and mostly wants to know whether the opening is in trouble.

The top of the template in the Operations plugin's status-report skill, from Anthropic's anthropics/knowledge-work-plugins repository, answers that quickly. The Executive Summary is a 3-4 sentence overview of what is on track, what needs attention and the key wins. Right after it, the Overall Status gives one of three colors: green for On Track, yellow for At Risk, or red for Off Track.

```markdown
### Executive Summary
[3-4 sentence overview — what's on track, what needs attention, key wins]

### Overall Status: 🟢 On Track / 🟡 At Risk / 🔴 Off Track
```

Mei produces the report with `/status-report`, and the owner gets the summary and color before any tables.